**Q: Can the Zoom SDK live in an Android Dynamic Feature Module?**

Not with Zoom's support. The SDK Size Optimization guide in the Zoom plugin of Anthropic's knowledge-work-plugins repository reports that Zoom has confirmed it does not support Android Dynamic Feature Modules for its SDK. The guide names the failures: resource linking errors occur, and `Resources$NotFoundException` is thrown at runtime. Community workarounds are unsupported and may break. For reducing Android size, the guide points instead to ABI filtering, which limits the build to needed CPU architectures with `abiFilters`, and to Android App Bundles for Play Store distribution.